The Helm instructions for configuring the Claude Enterprise MCP tunnel stack also serve installs deployed with Argo CD or `kubectl apply`. The exception is any documentation heading or tab that names one of those tools, which such an install follows instead. Whatever the deployment tool, a setting edited on a running install has to be put in use by applying the change.